**Questions and answers about Gong's Claude marketplace plugin**

**How many tools does the Gong plugin give Claude, and what are they called?**
There are three. Their exact names are `ask_account`, `ask_deal` and `generate_brief`.

**Where does the plugin's information come from?**
It draws on Gong AI OS data. The revenue insights that the plugin brings into Claude workflows come from that data.

**What does Gong's listing say teams can do with it?**
In the listing's words, the plugin helps teams "ask questions, generate briefs, and surface risks, objections, next steps, and stakeholder context from Gong AI OS data."

**Which tool name refers to briefs?**
That is `generate_brief`, the only one of the three whose name does not start with `ask_`. The remaining two, `ask_deal` and `ask_account`, name a deal and an account respectively.

**Besides risks, what else is the plugin described as surfacing?**
According to the listing, objections, next steps and stakeholder context are surfaced alongside risks, making four categories in total.

**Where is the plugin listed?**
It appears among the plugins in the Claude marketplace on claude.com, under the name Gong, where it is presented as a way to bring revenue insights into work done with Claude.